**Attaching files in Claude Desktop's Code tab**

File attachments let you hand Claude Code images, PDFs, and other files, for example a screenshot of a bug, a design mockup, or a reference document. Add them with the **+** button beside the prompt box, or drag and drop them onto the prompt. WSL sessions can be more limited: when the **+** menu reads **Add image** rather than **Add files or photos**, images are the only attachable type. Any other file in that session's folder has to be @mentioned by typing `@` and its filename.